**Q: Who do I go to for a Claude Enterprise key with `read:analytics` and `write:members`? My manager is an organization owner and said she'd just make it for me.**

She can't, because neither scope is available to her. On an Enterprise Admin API key, an organization owner may select Compliance API scopes only, and `read:analytics` and `write:members` belong to the Analytics APIs and Admin API user management respectively. The person to ask is the primary owner, who can select any scope.

The primary owner is also the one to ask when an organization owner needs a key for an organization other than their own, even if that key would carry only Compliance API scopes.